A research assistant that Aiko built went off track partway through a long conversation. The opening exchanges were good; everything after them followed a wrong assumption. She wants a fresh branch that keeps the good start and drops the rest.

In the Claude Agent SDK for Python, `fork_session()` copies a transcript into a new session, and its `up_to_message_id` parameter sets the cutoff. The copy runs up to and including the message with that UUID. Without the parameter, the whole transcript is copied. Aiko gets message UUIDs from `get_session_messages()`, where each message has a `uuid` field:

```python
from claude_agent_sdk import fork_session, get_session_messages

sid = "550e8400-e29b-41d4-a716-446655440000"
messages = get_session_messages(sid)
last_good = messages[3]

forked = fork_session(sid, up_to_message_id=last_good.uuid)
print(forked.session_id)
```

A UUID that matches no message in the transcript raises `ValueError`.